A recipe site deploys from GitHub Actions, and its maintainers want runs from the main branch to act under a dedicated machine identity on Claude Platform.

A Workload Identity Federation (WIF) federation rule does this. It binds an issuer (`fdis_...`, the registered GitHub Actions identity provider) to a service account (`svac_...`, the non-human identity). JWTs that satisfy `match` can mint tokens acting as `target`. With an `org:admin` OAuth token in `ANTHROPIC_AUTH_TOKEN`, the Python SDK creates it through the Admin API:

```python
client = anthropic.Anthropic()

rule = client.organization.federation.rules.create(
    name="gha-deploy",
    issuer_id="fdis_01ABCDEFabcdef0123456789XY",
    match={
        "subject_prefix": "repo:my-org/my-repo:ref:refs/heads/main",
        "claims": {"repository_owner": "my-org"},
    },
    target={
        "type": "service_account",
        "service_account_id": "svac_01ABCDEFabcdef0123456789XY",
    },
    workspace_id="wrkspc_01JwQvzr7rXLA5AGx3HKfFUJ",
    oauth_scope="workspace:developer",
    token_lifetime_seconds=600,
)
```

The `subject_prefix` names the repository and the main branch, and `claims` names the repository owner. The `workspace_id` enables the rule in that workspace at creation, `oauth_scope` is `workspace:developer`, and the token lifetime is 600 seconds.